`message.account` and `chat.last_addressed_handle` are the two values in `chat.db`, the Mac's Messages database, that the Claude Code iMessage plugin's server reads at boot to learn the user's own addresses. Messages from those addresses skip the access gate. A complication follows: what the user types to themselves and what the server sends back are both recorded in `chat.db` as from-me. The server separates the two by keeping a 15-second window of recently sent text and matching against it.